The agent session manager `claude_code.py` in the riv2025-long-horizon-coding-agent-demo, an archived agent that builds apps from GitHub issues, learns which project to work on from the argument `--project {project_name}`. That argument is supplied by `bedrock_entrypoint.py`, which looks the name up in the container's environment with `os.environ.get("PROJECT_NAME", "canopy")`, falling back to `canopy`. The value reaches the container through AgentCore as an environment variable, and its origin is the Makefile's `PROJECT_NAME` setting, which also defaults to `canopy`.